**Q: I've just started administering our Claude Enterprise tenant. How do I put people into an RBAC Group and take them out again using the API?**

The Claude Platform Organization API has three endpoints for the membership of an RBAC (role-based access control) Group:

```
GET /v1/organizations/rbac_groups/{rbac_group_id}/members
POST /v1/organizations/rbac_groups/{rbac_group_id}/members
DELETE /v1/organizations/rbac_groups/{rbac_group_id}/members/{user_id}
```

`GET` lists the group's members, `POST` on the same path adds a User, and `DELETE` with the user's ID appended removes that User. One restriction covers both adding and removing: membership of groups provisioned by an identity provider (source type `"scim"`) cannot be modified via the API.